**Some of our services never set `inference_geo` when calling Claude Platform on AWS. What geography do they get, and can we control that centrally?**

A request without `inference_geo`, the parameter that selects where inference runs, first looks to its workspace. If the workspace has a `default_inference_geo` configured, the request uses that value. If it has none, the request uses `global`, which lets inference route to any Anthropic-operated data center worldwide at standard pricing.

Central control exists at the workspace level. Claude Platform on AWS offers both workspace geography settings, `allowed_inference_geos` and `default_inference_geo`. Configuring the default is the way to set the geography for services that omit the per-request parameter.